`ant beta:agents list`, like every other `ant` command, reaches your self-hosted Claude Managed Agents server when it runs in a terminal where `ANTHROPIC_BASE_URL` and `ANTHROPIC_API_KEY` point at that server. Reserve one terminal for this purpose. The `ant` CLI and the SDK are not the only programs that read those two variables: Claude Code and `docker compose` read them too, so run neither of them in the reserved terminal.

```bash
ant beta:agents list
```